**Discarded or kept the stopped response? What to send next**

An application that throws away all of a Claude Opus 5.6 response stopped by a safety classifier explains the stop in a `text` block added at the end of its last `user` message. One that keeps the stopped response writes a fresh `user` message instead, leading with one error `tool_result` block per tool call that never ran. In both cases the wording is the same refusal note:

```text
Your response above was stopped by a safety classifier — this is not a tool or API error. The rest of it was withheld, and tool calls in it that had not finished did not run. Do not produce that content again, even reworded. Assume the stop was right. Tell the person that an automated safety check stopped the response and don't guess why it happened.
```